# Design note: three data streams from Claude Desktop on 3P

Claude Desktop on third-party (3P), the mode that sends model inference to a provider you configure, has three data streams with separate destinations and separate controls.

**Conversation content goes to the inference endpoint.** Prompts, responses, files, and tool outputs are sent only to the endpoint in your configuration, and the provider determines what happens to them there. The app stores this content only on the local machine. Enabling SSH remote sessions extends the path: Claude Code runs those sessions on a remote host, which receives the content, sends it to the endpoint, and keeps it in its own storage.

**Crash reports and product analytics go to Anthropic.** Conversation and user data are scrubbed out before sending. Configuration keys can disable this telemetry entirely.

**Session activity can go to your own OpenTelemetry collector.** This export is independent of the telemetry sent to Anthropic. What it carries depends on settings and version.

| Condition | Content in the export |
| - | - |
| Default | Metadata only |
| Explicit opt-in | Prompt and tool content |
| Skill scanning turned on | Records of scan results |
| Claude Desktop 20.3155.0 or later | Users' ratings of Claude's replies, with their typed comments |

The last two rows affect how a collector should be planned, because they can add text beyond plain metadata. The summary in a scan result record can quote the skill or plugin that was scanned, and rating comments contain what the user typed. An administrator deciding who can read the collector's data should therefore check the skill scanning setting and the installed app version along with the content opt-in.